**Q: Found `test_hooks_latched` set to `true` on a completed EDR install event from Claude Desktop. Safe to ignore?**

Don't ignore it if the record came from a released build. The `test_hooks_latched` attribute can appear on both of Claude Desktop's EDR (endpoint detection and response) install events, `lam_vm_edr_extension_install_completed` and `lam_vm_edr_extension_install_failed`, and its value should be `false`. When it is `true` on a completed event from a released build, treat that sensor install in Claude's virtual machine as unconfirmed, even though the event reports success. Then check how the app was started on that device.